Four strict tools, each with six parameters left out of `required`, add up to 24, and that is the maximum for a single request on Claude Mythos Preview and models numbered 5.5 or lower. No individual tool needs to look complex for this to happen, since every schema of a `strict: true` tool and every JSON output schema in the request contributes to one sum. This complexity limit of structured outputs is the limit on optional parameters.